Four questions need answers before Claude Managed Agents (beta) can start sessions on a timer: which agent, in what environment, doing what, and when. A scheduled deployment create request answers each one. In the Python SDK's `client.beta.deployments.create` call, `agent=agent.id` identifies the agent and `environment_id=environment.id` identifies the environment. The task comes from `initial_events=[...]`, which must contain at least one `user.message` or `user.define_outcome` event. Timing goes in `schedule={...}`, and a label such as "Weekly compliance scan" goes in `name`.